Voice recordings from Claude's voice mode are not kept by Anthropic by default. The speech is turned into text, the audio is then deleted, and the transcript goes into chat history in the same way as a typed chat. Users on the Free, Pro, Max, and Ultra plans have an option to share their recordings with Anthropic, which uses them to help improve voice mode and dictation (speech-to-text entry of prompts).